**Q: In my usual tool loops I stop reading once the agent needs something from me. Which stop reasons can end the Claude Managed Agents async tools tutorial program in Python?**

Its idle branch exits on any stop reason except `requires_action`:

```python
case "session.status_idle":
    if event.stop_reason.type != "requires_action":
        print(f"Session idle: {event.stop_reason.type}")
        break
```

At `requires_action`, a call is waiting on your client, such as the `deploy` tool still running in the background. The turn isn't over, so the program keeps reading the event stream, and that value never appears on the last line. A normal run prints `Session idle: end_turn`. If you see a different name there, the session went idle for that other stop reason. A `session.status_terminated` event also ends the loop, without printing the line. Managed Agents is in beta (`managed-agents-2026-04-01`).